**Q: I changed the human review setting for a workspace half an hour ago and nothing seems different. Did it fail?**

Not necessarily. A change to Anthropic Human Review, the review of automated safety monitoring findings by Anthropic's team, can take up to 2 hours to apply.

The setting is configured per workspace on the Data retention page (platform.claude.com/data-controls/retention), and an Organization Admin makes the change. On Claude Platform, turning it off on Anthropic-managed storage requires Enterprise Data Controls, which is in beta.

Your platform matters too. On Claude Models on Google Cloud (Anthropic managed) and on Claude Platform on AWS, the only way to turn Anthropic Human Review off is to use Enterprise Frontier Safeguards, the offering in which you bring your own storage and review.